Of everything in a request that asks Claude for schema-shaped JSON, one part is held in a cache afterward: the JSON schema, for as long as 24 hours counted from its last use. Neither the prompt text nor the answer that Claude generates is stored. Covered Models are subject to restrictions. These are the terms under which structured outputs on Claude Platform carry a Zero Data Retention (ZDR) eligibility of "qualified."